The legal-clinic memo skill in Anthropic's claude-for-legal repository lists four things it does not do. It does not write the analysis; it scaffolds IRAC (Issue, Rule, Application, Conclusion) and flags gaps. It does not provide verified rules, since every rule statement stays unverified until the student researches it. It does not reach conclusions: "The C in IRAC is blank on purpose." And it does not replace the conversation with the professor, for which the Strategic list under Open Questions is the agenda, not a substitute.